"Build the agents that run your GTM" is the tagline on one of the plugin listings in the Claude Marketplace, and GTM in that line is short for go-to-market. Someone who wants this plugin finds an "Add to Claude" option on its page. The listing belongs to Spara, and its address in the marketplace's plugins section is claude.com/marketplace/plugins/spara.